**`/compact` and one-shot `query()` calls (Claude Agent SDK)**

`/compact` summarizes older messages in a conversation, which makes it a poor match for a fresh one-shot `query()` call. Such a call begins with empty context, leaving the command no history to act on. Send `/compact` in a Claude Agent SDK session that already has prior turns. Two examples are streaming input mode, where several prompts travel over a single connection, and a session that you are resuming.